A technical writer on Linux reuses an old settings file that protects a path inside what used to be a folder. That name is now an ordinary file, and her sandboxed tool can no longer edit it. The setting reads:

```json
"denyWrite": ["f/x"]
```

Anthropic Sandbox Runtime (srt) relies on bubblewrap, which can only deny a path by mounting over it, so an absent `denyWrite` path ordinarily gets a mount point, an empty placeholder at that location. Here `f` is a file, and no mount point can be made below a file. srt binds the file itself read-only instead, which keeps it there. That is why `f` rejects her edits even though she only named `f/x`.